Some tasks demand explicit source citations, specialized domain knowledge, or current information. Developers building such applications with Claude or another language model can supply material from outside the training data at runtime, so the answer rests on evidence, depends less on what the model memorized, and is more factually accurate. The technique suited to these needs is retrieval augmented generation, abbreviated RAG.